**Writing unit tests for a cache pre-warm client: which inputs should I expect the API to refuse?**

Cover five cases. On the Claude API, a request with `max_tokens: 0` (the zero-output call used to pre-warm the prompt cache) returns `invalid_request_error` when any of these is true:

1. It is placed inside a Message Batches request.
2. It forces tool use with `tool_choice` of `{"type":"any"}` or `{"type":"tool"}`. Test both values.
3. It sets `output_config.format`.
4. It sets `thinking.type: "enabled"`, the extended thinking setting.
5. It sets `stream: true`.

For the passing case, assert on a response with `content: []`, `stop_reason: "max_tokens"` and a populated `usage` block. Note that `output_config` itself isn't the problem: an `effort` value inside it is fine, and so is adaptive thinking.